**CommandChannel (Zoom Video SDK for Web)**

`CommandChannel` is one of the Level 2 feature clients in the Zoom Video SDK for Web. The Zoom plugin's API reference gives it two methods that take text: `send(text)` goes to all participants and `sendToUser(userId, text)` goes to one user. A received command fires `command-channel-message`, whose payload holds `senderId`, `senderName`, `text` and `timestamp`. The channel's status is reported by `command-channel-status`, with a `ConnectionState` payload.

```
send(text)                → ExecutedResult   // send to all
sendToUser(userId, text)  → ExecutedResult   // send to user
```